`build-zoom-video-sdk-app` is a skill in the partner-built Zoom plugin for Claude, which is kept in Anthropic's knowledge-work-plugins GitHub repository. It is invoked as `/build-zoom-video-sdk-app` and serves as a reference skill for the Zoom Video SDK. Its description says to use it after a request has been routed to a custom-session workflow, in cases where the user needs full control over the video experience rather than an actual Zoom meeting.